A host page can interfere with an embedded Zoom meeting through its own styling: a global CSS reset may break Zoom's UI layout, and an overlay or z-index value may cover the meeting container. Advanced media features add a conditional check, validating cross-origin isolation (COOP/COEP) where it is required. These three points make up "Confirm Browser + Security Prereqs," step 4 of the Zoom Meeting SDK preflight runbook in the partner-built Zoom plugin of Anthropic's knowledge-work-plugins repository.